# Briefing: Getting the GitHub Side of the Coding Agent Demo Working

The archived repository anthropics/riv2025-long-horizon-coding-agent-demo contains an agent that builds applications from GitHub issues on AWS Bedrock AgentCore, and it requires a GitHub repository with Actions enabled. Its LEARNINGS.md records three obstacles that affect the workflows and the issue-poller.

**Uploading workflow files.** In some corporate environments a git hook, for example a code-scanner hook, prevents `git push` to any repo missing from an allowlist. The workaround given is the GitHub Contents API, where `<GH_OWNER>/<GH_REPO>` is the target repo:

```bash
gh api repos/<GH_OWNER>/<GH_REPO>/contents/<PATH> \
  -X PUT \
  -f message="chore: add file" \
  -f content="$(base64 -i <LOCAL_FILE>)"
```

**Assuming a role from Actions.** During the deployment the GitHub Actions IAM user could call `sts:AssumeRole` but not `sts:TagSession`. Setting `role-to-assume` in `aws-actions/configure-aws-credentials@v4` requires both, so `sts:TagSession` has to be added alongside `sts:AssumeRole` in that user's policy.

**Detecting stale sessions.** The issue-poller relies on a health-check signal to notice stale sessions, and that signal depends on SSM parameters. No CDK-generated policy included `ssm:PutParameter`, so the function `store_session_state_ssm()` in `bedrock_entrypoint.py` failed without an error, leaving `/claude-code/session-id` and `/claude-code/current-issue` unwritten. The agent itself was not broken, but the signal was gone. An inline policy fixes it by allowing four actions, `ssm:PutParameter`, `ssm:GetParameter`, `ssm:GetParameters` and `ssm:DeleteParameter`, on this resource, with `<REGION>` and `<ACCOUNT_ID>` replaced by the target region and account number:

```
arn:aws:ssm:<REGION>:<ACCOUNT_ID>:parameter/claude-code/*
```